Anneke's helpdesk bot forwards each employee's question straight to Claude. When someone asks "What repositories do I have?", her code has sent only the question and said nothing about the GitHub tools that the company runs on a Model Context Protocol (MCP) server.

The fix is a step before the call to Claude, because the application server needs to know which tools are available first. Her server asks the MCP client, its bridge to MCP servers, for a list of tools. The client sends a `ListToolsRequest` to the MCP server and gets back a `ListToolsResult` with all available tools. With that in hand, Anneke's server makes the initial request to Claude containing two things: the user's question and the list of tools. Claude can then analyze the tools and respond with a tool use request when it needs one to answer.